**Q: I'm new to Claude Code and trying to build a mental picture of what makes a session add up. Once Claude has read a file, is that paid for and done?**

No, because nothing in the conversation is sent just once. A file Claude read or the output of a command it ran goes out again on every later turn for the rest of the session. Those re-sends come from the prompt cache (saved state for tokens the server has already processed), so they are cheap, but they are not free. They also occupy room in the context the model has to think around. Lydia Hallie's article "Maximizing the value of your Claude Code sessions" reduces the cost model to three things: how many tokens end up in the context, how many turns they stay there, and how many contexts you run at the same time.